`read:compliance_user_data`, held alone, opens neither the Activity Feed nor organization data on the Claude Compliance API. Calling `GET /v1/compliance/activities` with such a key returns 403 with type `permission_error`:

```text
Missing required scopes. Got: ['read:compliance_user_data'] Needed one of: ['read:compliance_activities', 'read:org_audit']
```

The organizations, roles, groups, effective-settings and Security posture endpoints reject the key in the same way, with `read:compliance_org_data` named in place of `read:compliance_activities`.